The supplier of a museum's collection database has started offering a remote Model Context Protocol (MCP) server. The developer of the museum's visitor guide, which already calls the Messages API, assumes that she must now build and operate a client program to talk to it.

The MCP connector makes that step unnecessary. It connects to remote MCP servers straight from the Messages API, with no separate MCP client. Claude Platform groups it with the server tools, which run on Anthropic's infrastructure and need no handler code in the application.

The connector is for remote servers, and the supplier's server qualifies. A developer who does want to build an MCP client has another path, the Model Context Protocol project's own guide to building one.